A video studio uses a Claude agent to rename and sort rendered files on its own machines. Jobs arrive in bursts a few times a week, and the developer wonders whether the process that carries out the agent's commands has to sit running between them.

With self-hosted sandboxes in Claude Managed Agents (beta), that process is the environment worker. It serves a `self_hosted` environment, which behaves as a work queue: the worker claims a session, runs Claude's tool calls locally, and posts the results back.

Workers can be deployed in two ways. An always-on worker stays up and serves the queue. Alternatively, workers can be triggered from webhooks. The studio's bursty schedule makes the webhook-triggered pattern the one to consider. A session created while no worker is connected stays queued rather than failing, and it waits until a worker claims it.